**What should a platform ask for when its customer owns the EFS bucket?**

Narrow access is enough. A platform serving Claude through Amazon Bedrock has to save the bucket on the end customer's project, and when the end customer holds the S3 bucket and KMS key for Enterprise Frontier Safeguards (EFS), the platform's AWS role needs the customer's grant to do it. On the key, the request is for `kms:GenerateDataKey` and `kms:Decrypt`. On the bucket, it is for `s3:GetObject` and `s3:PutObject`, limited to a single path: `amazon-bedrock-retention-storage-validation/*`.